Task decomposition is a model-routing pattern for lowering Claude API costs. An agent's task is split into pieces, and each piece goes to the cheapest model that can handle it. The Claude Cookbook guide "Cost Optimization on the Claude API" (August 9, 2026) applies it to auto insurance claims: five Haiku subagents gather the facts, and a single Sonnet call picks the action. In the guide's saved run this setup cost far less than one model reading the full underwriting manual, but it was less accurate, scoring 9/10 where the single-model Opus and medium-effort Sonnet runs scored 10/10.